Priya builds a scheduling tool that already renders as an MCP App inside Claude conversations. She changed her server so people could open it with one click, but nothing new showed up at claude.ai/artifacts, and she spent an hour looking for a warning message.

There is none to find. When Claude leaves an MCP App off the **Artifacts** page, it displays no error. The feature Priya wants is a global entry point, a mark on one of her connector's tools. Her first step is to refresh the tools list: open claude.ai/customize/connectors/yours, select the connector, open the three-dot menu and click **Refresh tools list**. If the app is still missing, she goes through the conditions one by one: the marked tool's `_meta`, the connector, her own account and her organization.